From davidondrej/skills, which the listing marks as MIT, Lex from SigmaStudioz adapted a plugin that now appears in the Claude marketplace. That adaptation deals with passing bounded work to another AI agent such as Codex, Cursor, Pi, Claude Code or Hermes, and it is listed under the name Delegating to Agents.